**Glossary: scope terms in the `ant` CLI**

These entries define the vocabulary behind OAuth logins in `ant`, Anthropic's command-line tool for the Claude API.

**Profile.** A named set of configuration and credentials that `ant auth login` creates. A command picks one with `--profile` or the `ANTHROPIC_PROFILE` variable.

**Scope set.** The OAuth scopes requested at login. They stay on the profile after the login ends, and each token the profile mints carries all of them. Privilege therefore belongs to the profile as a whole. Put organization administration on its own profile, for example `admin`, and keep everyday inference on an unprivileged one, for example `default`.

**Default scope set.** What a plain `ant auth login` asks for. Privileged scopes are absent from it, so a login has to request them by name.

**Privileged scope.** A scope such as `org:admin`, which organization-administration endpoints use. The server grants one only to a user whose role has it.

**`--scope`.** A login flag that substitutes its value for the scopes the login would otherwise request. A login with `--scope "org:admin"` asks for that single scope, and the resulting token cannot call Claude.

**`scope` config key.** The same setting as stored on the profile, which `ant profile set` can edit. The edit leaves existing credentials untouched. As with other profile config changes, it takes effect once you run `ant auth login` again under that profile.

**`ant auth status`.** The command that reports what the active token carries. Run it after a login to see whether `org:admin` is present.